**Hi all, quick sanity check. Cluster A and cluster B both serve the same Claude Enterprise MCP tunnel, and each install got a setup token. Everything's working nicely. Anything that could bite us later?**

Yes: replacing a certificate authority (CA). Each install of the tunnel stack that has a setup token adds a CA, so your two installs added two. Two is also the most that a tunnel can hold, which means you're at the limit with no room left for a CA replacement.

The best practice for several clusters is to share your own CA between them, which keeps room free. Don't revoke one of your current CAs just to open a slot while an install depends on it. Requests on that install fail immediately, until an Owner adds the CA again or you replace it.